# Glossary: five terms you meet when batching Claude requests

These entries apply to the Message Batches API, which processes many Messages requests asynchronously at 50 percent lower cost.

**Server tools.** Web search, web fetch, code execution, MCP connectors, advisor and tool search. All six are available to requests inside a batch.

**Agentic loop.** The server-side cycle in which a request with server tools runs. The batch worker uses the same loop as the synchronous Messages API. A batch has no open connection to maintain, so one turn can go through more iterations than a synchronous request before it pauses.

**`pause_turn`.** A `stop_reason` value meaning that the turn did not complete. To finish it, submit the paused assistant content in a follow-up request, batch or synchronous, exactly as in the `pause_turn` continuation pattern. Requests that enabled Resumable Messages, a beta feature, follow another route: they continue in a later batch, and the resumption token travels with the paused content.

**Best-effort cache hit.** Prompt caching works in batches, and its discount can stack with the batch discount. Hits are not promised, though. Depending on traffic patterns, users typically see rates from 30 percent to 98 percent.

**`cancel_initiated_at`.** One of nine fields in the sample response to a cancel call, alongside `id`, `type`, `processing_status`, `request_counts`, `ended_at`, `created_at`, `expires_at` and `results_url`. In that sample it holds a timestamp, `type` is `"message_batch"`, `processing_status` is `"canceling"`, and both `ended_at` and `results_url` are `null`.